**Which ID fills each Claude Tag API path placeholder**

A Bundle in the beta Claude Tag API for Claude Enterprise organizations is addressed in paths by `{bundle_id}`, and that value begins with `capp_`. A Bundle target goes in `{target_id}` and begins with `btgt_`. For a Bundle credential, `{credential_id}` takes a value starting with `apc_`, and for a domain entry, `{domain_id}` takes one starting with `apr_`. Channels and Slack workspaces also get API-issued IDs: a channel's `id` starts with `slch_` and a workspace's `id` starts with `slws_`.